**Q: If a workflow blows past a limit, which error type do I get? I'd guessed `program_error`.**

**A:** It depends on the limit, and `program_error` isn't the type for it. For workflow runs in Claude Managed Agents (beta):

- `timeout_error`: the run reached its lifetime limit.
- `thread_limit_error`: it exceeded the limit on agents a workflow starts.
- `unknown_error`: it went over one of the server's other workflow limits, or the server couldn't continue it.
- `program_error`: the workflow's code failed, it broke a workflow rule other than a limit, or a thread failed or couldn't be created and the workflow let that end the run.

The type sits inside `result` on `workflow_run.status_ended`:

```json
{"type": "error", "error": {"type": "timeout_error", "message": "..."}}
```